Someone who has already set up the `product-legal` plugin from Anthropic's anthropics/claude-for-legal repository may want to go through the setup questions again, or may only want the connectors tested again. The first need is met by the `--redo` flag and the second by `--check-integrations`, which re-probes connectors and nothing else. Both flags belong to the command that runs the cold-start interview, `/product-legal:cold-start-interview`, whose argument hint reads:

```
argument-hint: "[--redo] [--check-integrations to re-probe integrations only]"
```